Claude in Amazon Bedrock has AWS as its operating party and runs on infrastructure that AWS fully controls. That makes it the offering to select over Claude Platform on AWS, which Anthropic operates, in three cases: the organization needs AWS-operated Claude, it requires FedRAMP High, or it needs AWS to be the sole data processor. The last two requirements occur at some organizations in regulated industries.